On launch day, the developer of a contract-drafting tool wants every safety switch flipped at once, including the one that halts misbehaving agents without a human. His agents spend long sessions assembling documents for waiting customers.

The better order on a self-hosted Claude Managed Agents server is to turn on risk detection first, read its findings, and enable automatic pause afterward. Pausing an agent stops its running sessions, so a half-finished draft would be interrupted. Automatic pause triggers when a check finds three or more high-risk sessions in 24 hours, and the agent remains paused until an administrator resumes it. The reviews are calls to Claude Haiku 5.5, which can flag a session by mistake. Seeing what gets flagged for his own agents first tells him what the switch would have stopped.